**My weather tool got invoked with `{}` after a streamed Claude turn in Java. I took that to mean Claude chose to send no arguments, so I fall back to defaults. Sound right?**

That conclusion isn't safe. In a message built by `MessageAccumulator`, the Anthropic Java SDK helper that assembles the final message from stream events, a tool input comes back as `{}` when it was cut off or when it wasn't valid JSON. Falling back to defaults could therefore run your tool on a call whose real arguments were lost.

Make two checks before executing anything. Look at `stopReason()` to see why the turn ended, and look at the input itself to confirm that the fields your weather tool needs, such as the location, are present. Run the tool only when both checks pass.